Holding too many video subscriptions is one way a Canvas API subscription fails on Windows, according to the rendering example in the partner-built Zoom plugin for Claude. The Zoom Video SDK reports that situation as code 3, HasSubscribeExceededLimit. The example's table of fail reasons has another entry that signals a subscription limit has been reached: code 5, named HasSubscribeVideo1080POr720PAndOneShare.